A lead developer at a small logistics company keeps hearing that her team's coding assistant picked up new security abilities, and she wants to know what actually changed before raising it at standup. Anthropic's changelog entry of Nov 24, 2026 answers her. It announced that the Claude Security plugin for Claude Code gained three capabilities, all in beta. First, it triages findings she already has, meaning it checks a list produced by her existing scanners. Second, it analyzes a repository's attack surface. Third, it reviews pull requests in GitHub Actions, through the plugin's own GitHub Action. She can install the plugin from inside Claude Code:

```
/plugin install claude-security@claude-plugins-official
```

Pull request review takes one more step, which is adding the workflow file to her repository.